**Q: If someone on my team deletes the KMS key we gave Claude, support can restore our data, can't they?**

No. When a customer-managed encryption key (CMEK) is deleted, Anthropic has no way to recover the data that the key protects. This holds on Claude Platform, where the key is attached to a workspace, and on Claude Enterprise, where one key applies to the whole organization. Switching to a new key isn't a way out either. A key attached to a Claude Platform workspace can't be removed or replaced, and the same goes for a key added to a Claude Enterprise organization. Make sure that everyone who administers the key in AWS KMS knows that it has to be kept.